Three proposals reach the developer of a roofing-estimate agent on the Claude API: make replies between tool calls terser, alter how requests are spread over time, and cap tasks that run too long. He planned to test all three with one method.

Each has a different cheapest route that can see its effect. Terser replies change what Claude writes across a task, and in an agent shorter replies change what happens next. Anything that alters what the model sees or writes across a task needs the whole eval, the project's full quality test.

The second proposal acts on the shape of traffic, so the logs can show it. The cap is a limit, and a limit can be assessed with a count on recorded runs. That count deserves attention because a stop that fires costs an answer.